Priya, a search engineer, logs every retrieval call while running a Python benchmark of her code search and finds ten more calls than she expected. She had copied the evaluation from the Claude Cookbook guide "Enhancing RAG with contextual retrieval" (published September 13, 2024), and those extra calls are intentional.

The guide's function `evaluate_db_advanced` tests hybrid search, which blends semantic embedding search with Elasticsearch BM25 keyword search. Before scoring anything, it passes the first 10 evaluation queries through `retrieve_advanced` as warm-up queries and throws the results away:

```python
warm_up_queries = original_data[:10]
for query_item in warm_up_queries:
    _ = retrieve_advanced(query_item["query"], db, es_bm25, k_values[0])
```

Measurement starts afterward. The function loops over each k value, `[5, 10, 20]` by default, and computes Pass@k, a metric of whether the correct "golden" chunks appear among the first k results. The warm-up results never enter those scores.